# Review Comments on a Draft Briefing About MCP Interceptors

A colleague drafted a briefing on interceptors, the planned Model Context Protocol (MCP) primitive for validating and transforming context operations. Each comment checks a sentence against the MCP Interceptors Working Group charter dated 2026-04-21.

> "Hooks will cover tool calls only."

This is too narrow. The planned lifecycle event hooks span tool calls, resource reads, prompt gets, sampling, and elicitation. They are also designed to extend to non-MCP context operations, including LLM completions and custom application-specific workflows.

> "The specification work stops at the two interceptor types and their hooks."

Three topics are missing. Alongside validators (pass/fail decisions), mutators (payload transformation), and hooks, the group is to specify an execution model that is aware of trust boundaries, the ordering of chains by priority, and the semantics of audit mode.

> "We can test with the CLI client and deploy on the common sidecar runtime."

Neither was at that stage. On 2026-04-21 both the CLI client for invocation and testing and the common interceptor sidecar runtime were marked Ideating. The items marked In Progress were the Go SDK reference implementation, the C# SDK reference implementation, and the sample interceptors for PII redaction, schema validation, and audit logging. Please add the date next to any status.

> "No help is planned for teams with existing middleware."

Migration guidance from ad-hoc middleware approaches is part of the group's documentation scope. That scope also includes how to author interceptors, how to configure chains, and the in-process, sidecar, and remote service deployment models.